# Architecture decision record: a second cluster for the MCP tunnel

**Context.** Our Claude Enterprise MCP tunnel has one install, meaning one copy of the tunnel stack, deployed with Helm on a single cluster. We want the tunnel to keep serving when a cluster stops, and the way to get that is a further install on another cluster or host.

**Eligibility check.** The tunnel's page in claude.ai has a **Connect tokens** section and shows neither a **Beta** badge nor a **Beta token**. Either of those two marks, or the absence of that section, would identify a research preview tunnel, and "Upgrading from research preview" would be required reading first.

**Decision.** Add a second cluster to the same tunnel.

**Constraint.** All installs together may run at most three tunnel clients, one for each pod or Docker Compose host. `gateway.replicaCount` defaults to 2, so leaving the default in both clusters would produce four. The existing cluster keeps 2 and the new cluster gets 1.

**Rollout**

1. Meet the Helm prerequisites, among them the new cluster's IP allowlist entry and outbound connections.
2. Fix the replica counts. Any existing cluster whose count changes has the change applied. Ours stays at 2, so nothing is applied there.
3. Working from a new directory, follow the Helm setup from start to end with `gateway.replicaCount` set to 1, observing the steps marked as different for another install of an existing tunnel.

**Consequences.** A request can arrive at either cluster, because any connected tunnel client can receive it. Both installs must therefore have the same routes. Every MCP server behind the tunnel must also accept a request for a session that started through the other install.